**Q: How fast can an alternate supplier start shipping once Claude for Manufacturing puts it on a candidate list?**

Expect weeks to months, according to the plugin's supplier-quote-request skill. An alternate cannot simply start shipping. It first has to be qualified through sample parts, first article inspection (a full dimensional report on the first production part), often a full PPAP (the production-part approval package) and sometimes a site audit. The skill tells Claude to state the expected requalification path alongside the candidate list, so that nobody reads an alternate as available next month. It also gives this long lead time as the whole argument for starting a sourcing action off the back of a quality finding: "the clock is long and it has just started."